**Does `claude -p` tell me when a managed hook fails?**

*Question:* My understanding is that if one of our managed hooks breaks during a `claude -p` run, Claude Code can just keep going and we'd never find out. Still true?

*Answer:* That changed in Claude Code 2.1.348 (December 15, 2026). The release added a warning, written to stderr, for cases where `claude -p` continues although a managed hook couldn't run, timed out or returned invalid JSON. The warning reports that the run went on despite the failure, so capture stderr if you want a record. Windows is more limited: there the warning appears only with text output in a terminal, so a Windows run with other output settings won't show it.